A user-reported bill total, such as a monthly Claude API spend figure stated in conversation, ranks alongside app-side `usage` logs as evidence when no usage and cost reports are available. Under that tier, each lever's savings ceiling (the most a given cost change could save) is claimed as a percentage of the current bill. A dollar amount may follow only in parentheses, in the form "(~ $Y at your reported $X/mo)", since it is the user's own arithmetic and the percentage remains the claim.